Where should a Go developer look for removed single-member enums after moving to Claude API SDK v2 (API version `2026-10-21`)? Almost every case is a `Type` field on a struct under `client.Beta`, in Vaults, User Profiles, Sessions, Memory Stores, Environments, Dreams, Deployment Runs, Deployments, or Agents. Optional fields can be passed over: `BetaManagedAgentsBashToolConfigParams.Type`, for one, retains its enum. The required fields get their new types from the package that `TextBlockParam.Type` relied on earlier, `shared/constant`.